`claude auth login` is the terminal command that signs a developer in from Claude Code to an organization managed in the Enterprise Admin Console.

```text
claude auth login
```

The browser may ask for an email sign-in. The developer then selects the organization and clicks Authorize, and if the browser displays a code, pastes it into the terminal. Afterward the developer closes any Claude Code sessions that are open and runs `claude`. The sign-in is done on each computer the developer uses.